A shared repository of peer use cases was requested more often than any product feature by small business owners at Anthropic's workshops, and learning how fellow owners had handled the same problem came second only to the build session among highlights. From this, Lina Ochman of Anthropic drew the view, published September 10, 2026, that owners learn best from another owner applying AI to similar challenges. The results came from exit surveys taken on the Claude SMB Tour.